# The three required parameters of `client.messages.create()`

In the Anthropic Python SDK, requests to Claude go through one core function, `client.messages.create()`, where `client` is an instance of `Anthropic`. Every call has to supply three things: `model`, `max_tokens` and `messages`.

**`model`** is the name of the Claude model that should answer. The Claude Academy course "Building with the Claude API" uses `claude-haiku-4-5` together with the `anthropic<1` package.

**`max_tokens`** caps the length of the response. It works as a safety mechanism and should not be read as a requested length. Given `max_tokens=1000`, `claude-haiku-4-5` makes no attempt to fill 1000 tokens; it writes the answer that it considers appropriate. The number matters only when an answer runs long: at 1000 tokens generation stops, even if the model had more to say.

**`messages`** is the conversation history that you send to Claude. It resembles the thread in a chat application, and it holds two kinds of entries. A user message carries content that a human wrote and wants to send to Claude. An assistant message carries a response that Claude has generated. In a chat window, the question "What is quantum computing?" would be the user message, and the reply that defines it would be the assistant message.

Each entry in the list is a Python dictionary with two keys. The `role` key says who is speaking and takes either `"user"` or `"assistant"`. The `content` key holds the actual text:

```python
{"role": "user", "content": "What is quantum computing?"}
```